**If we run the self-hosted Agent Proxy for Claude Tag, does everything in a session stay inside our network?**

It doesn't. The self-hosted Agent Proxy, which is in public beta, runs in your network and carries the outbound traffic of sessions in a self-hosted environment. With or without it, what Claude reads and writes in a session reaches Anthropic, for example in the session's transcript. For Claude Tag sessions, and for the sessions and routines they start, Anthropic can also keep network events for requests that go through the proxy. It keeps those events on a best-effort basis.